**Q: After applying an `anthropic_beta_tunnel`, what can I read back from it besides the hostname? I'd particularly like to tell whether a tunnel has been archived.**

The Anthropic Terraform provider's `anthropic_beta_tunnel` resource, which manages an MCP tunnel, has three read-only attributes in addition to `domain`, the Anthropic-assigned hostname. The `id` attribute is the tunnel's unique identifier and starts with the prefix `tnl_`. The `created_at` attribute is an RFC 3339 datetime string recording when the tunnel was created. The one you want is `archived_at`: an RFC 3339 datetime string recording when the tunnel was archived, which is null for a tunnel that is not archived.